**Q: My guess is that profile pictures and virtual backgrounds fall under Zoom's `user:write` along with the rest of the user operations. Correct?**

That guess holds. In the classic OAuth scopes reference that ships with the Zoom plugin for Claude (anthropics/knowledge-work-plugins), `user:write` is described as "View and manage your user information", and its list includes Upload a user's profile picture, Delete a user's profile picture, Upload Virtual Background files and Delete Virtual Background files.

The scope also handles two other groups. For assistants, it has Add assistants, Delete a user assistant and Delete user assistants. For schedulers, it has Delete a scheduler and Delete user schedulers. List user assistants and List user schedulers are associated with `user:write` as well.